**The three checkpoints of the `closed` set (Python)**

`closed` collects the IDs of tool calls that have a result, in the Python reference client for Claude Managed Agents async tools. It is filled from `user.custom_tool_result`, `agent.tool_result`, `user.tool_result` and `agent.mcp_tool_result` events. The handler consults it twice: when a tool-use event arrives, and when the server echoes a confirmation. The third check isn't built in. The developer's custom tool code should look again before any step that can't be undone.

```python
if event.type in ("agent.tool_use", "agent.mcp_tool_use", "agent.custom_tool_use") and event.id not in closed:
    ...
if call and event.result == "allow" and call.id not in closed:  # on the echo
    ...
```